**Q: My coworker and I want to test our Zoom Video SDK Flutter build on two phones this afternoon. What's the least we need on screen for that to be a useful test?**

The partner-built Zoom plugin in the anthropics/knowledge-work-plugins repository has a "minimum realtime media UX checklist" for practical two-device validation of a Flutter Video SDK app. It lists seven items.

Five of them are controls: joining and leaving the session, muting and unmuting the local mic, turning local video on and off, switching the camera, and toggling the speaker. The other two are views. One is the set of remote participant video tiles, which is where each of you would see the other. The second is an event log panel, and the checklist specifies that it be timestamped.